Quotes for posters, flyers and banners at a print shop come from an assistant running on Claude Sonnet. The developer has just finished its quoting instructions, has a stack of past customer requests to try, and needs to know what to watch for in the results.

The instructions are an Agent Skill on Claude Platform. A Skill acts as an addition to a model, so its effectiveness depends on that model, and each model has its own testing consideration. For Claude Sonnet, the balanced model, the question is whether the Skill is clear and efficient.

She runs the past requests on Sonnet and judges the Skill on those two qualities. If the shop later adds another model, it needs testing too: on Claude Haiku the check is whether the Skill gives enough guidance, and on Claude Opus whether it avoids over-explaining.